**Anything to set up before stepping away from a hill-climbing loop?**

*Tomorrow is my first try at letting `/claude-api hillclimb` run several rounds while I'm in meetings.*

Yes, deal with permissions first. A round that nobody is watching can stall on a permission prompt, so ahead of the first unattended round you should be shown the exact eval runner command and asked to allow it for the session. Keep the allowlist entry that results to that one command. Whatever it executes runs under your standing approval, which makes the entry the loop's security boundary. For the same reason, pin the runner's dependencies with a lockfile and `npm ci`.